**Q: We use preserved thinking on the Claude Messages API. If an async tool sends a progress update or delivers its answer turns later, does that count as altering history and fail the prefix check?**

No. Preserved thinking is supported with async tools. A running result (sent while the call is still in progress) and a late result (sent after the conversation has moved on) are both new content at the end of the conversation, so they pass the prefix check.

The risk comes from changing earlier content, for example adding or editing the wait tool entry, or editing a result that sits before a response with a thinking block. What happens after a failed prefix check depends on the model, so check the behavior for the specific model you call.